**ThoughtSpot Spotter in the Claude marketplace: an overview**

ThoughtSpot Spotter is a plugin made by ThoughtSpot and listed in the Claude marketplace at claude.com/marketplace/plugins/thoughtspot-spotter. Its listing carries the tagline "Your AI data analyst, from question to trusted insights," and offers an "Add to Claude" link.

The listing names two audiences, business teams and data teams. It also describes a range of work that starts with everyday data questions and extends to high-level strategic analyses. Across that range, the listing claims, Spotter helps both kinds of team get answers and insights they can trust, validate and act on. The stated aim is to enable everyone to use data to drive the business forward. These statements are the listing's own description of the product.

Alongside the description, the marketplace page lists the plugin's tools, meaning the named operations the plugin provides. There are five:

- `check_connectivity`
- `create_analysis_session`
- `send_session_message`
- `get_session_updates`
- `create_dashboard`

Three of the five names contain the word "session": `create_analysis_session`, `send_session_message` and `get_session_updates`. The remaining two, `check_connectivity` and `create_dashboard`, do not. Two of the names begin with the verb "create," one for an analysis session and one for a dashboard.